**Four misconceptions about legal summarization with Claude**

**"Every document has one right summary, so a one-line request is enough."** No document has a single correct summary. When direction is missing, Claude can find it difficult to determine which details belong in the result. The best outcomes come from naming the specific information that the summary should contain.

**"A lawyer has no practical way to check what the model wrote."** A prompt can ask Claude to give accurate citations for all the legal points that it references. Those citations make it easier for legal professionals to review the summary and verify it. Attribution is also crucial in its own right, because legal summaries depend on it for credibility and for compliance with legal standards.

**"One metric will tell us whether the summaries are good."** Summarization differs here from many other natural language processing tasks: clear-cut, objective metrics are often unavailable. The judgment can be highly subjective, since readers do not all care about the same aspects of a summary. Teams therefore establish success criteria, meaning the named qualities against which a summary is assessed.

**"Using Claude for research means handing over the strategy."** In legal research, Claude quickly analyzes large volumes of case law, statutes and legal commentary. It can find relevant precedents, draw out key legal principles and summarize complex arguments. The research moves faster as a result, and legal professionals get to focus on higher-level analysis and on developing strategy.